A developer on a public-library catalog assistant wants a read-only report of the machine identities in the team's Claude organization, and assumes the administrative key sent in `x-api-key` is enough, since nothing is being changed.

It is not. The Workload Identity Federation (WIF) endpoints for service accounts, federation issuers and federation rules do not accept Admin API keys, for reads or for writes. They require an OAuth token with the `org:admin` scope, which Anthropic grants only to users and service accounts with the admin role. With the latest `ant` CLI, in a shell kept for administration:

```bash
unset ANTHROPIC_API_KEY
ant auth login --profile admin --admin
export ANTHROPIC_AUTH_TOKEN=$(ant auth print-credentials \
  --profile admin --access-token)
```

Unsetting matters: while `ANTHROPIC_API_KEY` is set, the SDK and CLI use the key and not the token. The sign-in also makes `admin` the active profile for other shells until the developer switches back.